# Decision guide: which latency lever fits a slow Claude API agent

Start from what makes the agent slow, then pick the matching levers. The model names below refer to the 5.5 generation on the Messages API, and behavior can change between generations.

**The task takes too many calls.**
- If every task opens with the same lookup, prefetch it.
- If results are long, return them in bigger pages.
- If a run of calls ends in a sum, a filter or a count, use programmatic tool calling.
- If lookups are independent of each other, hand them to subagents on a smaller model.

**The model writes too much.**
- Ask for a short output shape, or use structured outputs.
- Lower effort, either overall or only on routine turns.
- If the agent writes text between tool calls, ask for no commentary.

**The output itself comes slowly once it has begun.** This is output tokens per second, the rate of generation between the first and last token.
- On Opus 5.5, turn on fast mode.
- For jobs that need little reasoning, move to a smaller model, provided the switch does not lead to more writing. A model with a higher output rate can still finish later when it has more to write.

**Typical tasks are fine, but the slowest ones run far too long.**
- Bound the loop with a timeout and a turn cap.
- Bound each call with `max_tokens`.
- Give the model a task budget or tell it the elapsed time.